**Since `"self"` bills us exactly as omitting the policy does, surely I can skip the beta header there too?**

No. What triggers the header requirement in Linked billing (Claude Platform OAuth, beta) is the presence of `billing_policy`, whichever payer it names. A request with `bill_to` set to `"self"` therefore needs `user-profiles-billing-2026-10-01`. In the Python SDK, use the beta Messages method:

```python
import anthropic

client = anthropic.Anthropic()

message = client.beta.messages.create(
    model="claude-opus-5-6",
    max_tokens=1024,
    messages=[{"role": "user", "content": "Hello, Claude"}],
    betas=["user-profiles-billing-2026-10-01"],
    user_profile_id="uprof_01HV9Z",
    billing_policy={"type": "billing_policy", "bill_to": "self"},
)
```

To pay yourself without the header, remove `billing_policy` entirely and keep `user_profile_id`. Either form is refused with `linked_billing_required` when Anthropic has limited your organization to billing customers.